Predictive maintenance is out of reach for a manufacturer that cannot collect and analyze production data in real time. Modern enterprise planning and optimization tools cannot be integrated with legacy systems that were built for isolated production lines. Smart factory initiatives and Industry 4.0 adoption are blocked by the vendor lock-in that proprietary automation code produces. Anthropic lists these three obstacles for the manufacturing sector in its Code Modernization Playbook.